**Q: Our network logs show `HEAD` requests from Claude Desktop to our inference endpoint after an outage. What are they, and do they carry anything sensitive?**

They come from Claude Desktop on third-party (3P) checking whether the model inference host is back. After a local Code session loses its connection to that host, the app sends it `HEAD` requests. These requests include no API key, no token, and no conversation content.

Once the inference host answers, Claude Desktop sends **Try again** in the affected session by itself. It does this up to three times. The requests go to the same model inference host that the local Code session was using when the connection dropped.